**Ran skill-creator in a normal Claude chat. No pass rates, no comparison. Broken?**

No, that's how it behaves in chat. `skill-creator`, Anthropic's skill for writing and testing other skills, handles chat evaluations sequentially: it goes through the agreed test prompts one at a time and shows you each result right in the conversation.

The extras you were looking for belong to Cowork and Claude Code, where `skill-creator` does more. In those two products it also runs your prompts without the skill as a baseline, executes everything in parallel, and reports pass rates, timing and token counts. If you need a measured comparison for your custom skill, run the evaluation in one of them.